**Stopping Code sessions from sending Auto mode session details**

To keep Code sessions in Claude Desktop on Amazon Bedrock Mantle from sending session details to the provider for the Auto mode review past February 16, 2027, turn off **Allow Auto mode** (`autoModeEnabled`) ahead of that date. Claude Code's built-in safety check ends then, and sessions request the provider's review even where a value of `0` is set for the variable some organizations rely on, `CLAUDE_CODE_AUTO_MODE_SERVER`.